SQL analysis, column-level lineage, dbt build/test/run, warehouse profiling, FinOps and database connectivity are the areas covered by a set of 100+ purpose-built data tools. The toolset belongs to altimate-code, a specialized CLI agent. Both the count and the list of areas are claims made in the Claude marketplace listing for Altimate Code, the plugin that sends dbt and warehouse work to that agent.